Quiz night in a film club's chat server fell silent: the trivia bot that writes the questions fails on every call to the Claude API. The volunteer who maintains it restarts it and adds retries, and nothing changes. The bot's configuration names this model:

```
claude-3-haiku-20240307
```

That is Claude Haiku 3, which Anthropic retired on April 20, 2026. From that date, all requests to the model returned an error. Restarts and retries cannot help, because the failure comes from the model named in the request.

Anthropic recommended upgrading to Claude Haiku 4.5. The volunteer's fix is to switch the bot's configuration from `claude-3-haiku-20240307` to Claude Haiku 4.5, search the rest of the code for other uses of the retired ID, and run a test round before the next quiz.